A table of role permissions at a fishing-charter marketplace lists `slab/` and `media/`, yet a colleague points at `safeguards-data/slab/` in the setup file and asks which rows apply there. The marketplace's Claude trip planner uses Amazon S3 customer-owned storage for Enterprise Frontier Safeguards (EFS, in beta), with seven IAM roles for Anthropic's access.

Five roles carry their permissions over to the matching prefix under `safeguards-data/`: `ingest`, `read`, `maintenance`, `media-erasure` and `verify`. Since `ingest` writes under `slab/`, for example, it may also write under `safeguards-data/slab/`. The bucket's lifecycle rules and its bucket policy cover these nested prefixes too. The table needs a note on those five rows saying that each listed prefix has a counterpart below `safeguards-data/` with the same permissions.